The Function Health connector, which links Claude to a member's Function lab results, is set up by an individual Claude user in four steps:

1. In Claude.ai or the Claude Desktop App, go to Settings > Connectors.
2. Find "Function Health".
3. Click "Connect".
4. Follow the instructions to log in with Function credentials.

The initial setup cannot be completed from the Claude Mobile app. The connector is available to Claude Pro, Max, and Ultra users in the United States.